# The Three Notebooks of the Claude Skills Cookbook Compared

Anthropic's Claude Skills Cookbook (in anthropics/claude-cookbooks on GitHub) teaches Skills, the task-specific packages of instructions, code and resources that Claude loads dynamically. The teaching is divided among three Jupyter notebooks.

| | Notebook 1 | Notebook 2 | Notebook 3 |
|---|---|---|---|
| Title | Introduction to Skills | Financial Applications | Custom Skills Development |
| File in `notebooks/` | `01_skills_introduction.ipynb` | `02_skills_financial_applications.ipynb` | `03_skills_custom_development.ipynb` |
| Aim | Fundamentals through quick-start examples | Business use cases with financial data | Creating your own specialized skills |

Notebook 1 is the designated starting point. It explains the Skills architecture, sets up the API with beta headers, and walks through a first Excel spreadsheet, PowerPoint generation and PDF export.

Notebook 2 turns to finance. It builds financial dashboards with charts and pivot tables, covers portfolio analysis and investment reporting, chains formats in a workflow running from CSV to Excel to PowerPoint to PDF, and discusses token optimization strategies.

Notebook 3 is about authoring skills. Its projects are a financial ratio calculator, a company brand guidelines skill and, labeled as advanced, a financial modeling suite. Best practices and security considerations are also treated here.

Several key features that the cookbook claims for itself show up in this division. Its "Financial Focus," meaning real-world examples for finance and business analytics, is visible in the dashboards and portfolio reports of Notebook 2 and in the ratio calculator and modeling suite of Notebook 3. "Custom Skills Development," learning to build and deploy your own skills, gives Notebook 3 its title. The cookbook also lists "Production-Ready Examples," described as code you can adapt for immediate use.